**Where the "200K limit isn't enforced" warning appears**

Claude Code's "200K limit isn't enforced" warning, tied to `CLAUDE_CODE_DISABLE_1M_CONTEXT=1`, goes to one of two places. In non-interactive mode with text output, it is printed on stderr. In an interactive session, in a background session, or with `--output-format json` or `stream-json`, it is written to the debug log. Running with `--debug` captures that log at `~/.claude/debug/<session-id>.txt`. Before v2.1.305, an interactive session printed the warning on stderr at startup.